A seminar organizer plans to present the outcome of a proof attempt that settled one statement and then tried a harder one. She needs to know how the document separates the two.

When the draft step of the `siege` skill (math-proof plugin, Claude Code) falls back to an earlier proved goal, the judge sub-agent states that goal as the theorem of `proof.md`. It writes the complete argument in full from the result files that the claims ledger names. Where the ledger names a `.partial.md` file, the notes of a worker that was cut off, the judge takes the text from the verify query files that carried it and whose answers certified it. The raised goal comes afterward, as a statement that was attempted, with whatever was established toward it. The Status section says which is which.